**How many permission levels are there, and where does the shared key rank?**

*Quick one about single sign-on for self-hosted Claude Managed Agents.*

Three roles are built in: `admin`, `developer`, and `user`. The server picks a caller's role by reading the groups in the token from your OpenID Connect identity provider and comparing them with the group-to-role mappings you configured. When several mappings match, the caller receives the highest of those roles.

The shared server API key ranks at the top. Enabling single sign-on doesn't disable or downgrade it: it remains a valid administrator credential with the same access as `admin`, so whoever holds it sees and changes everything.